**Q: I've got an afternoon of mindless grunt work for Claude Code. Can I dial the reasoning down, or shut it off completely?**

You can usually do either. A lot of the output tokens in a Claude Code session are thinking tokens, and the effort level, set with `/effort`, controls how much thinking the model does per turn. For a session you already know will be grunt work, Lydia Hallie's August 14, 2026 article suggests launching with thinking turned off:

```
MAX_THINKING_TOKENS=0 claude
```

This applies to that one session only, and she describes it as the step below `/effort low`. The exception is Fable 5, where it does not turn thinking off. An effort level picked with `/effort`, by contrast, sticks as your default for the next session.